**Q: For async tools on the Claude Messages API, how do I list the calls still in progress, and what timeout does the API enforce on them?**

The API offers neither. It doesn't report which calls are running, it measures no timeout, and it keeps no connection open during a wait. All it knows about a call's state comes from the conversation that you send, such as a `tool_result` with `status: "running"` and the later result for the same call. Four jobs belong to your application: running the work, keeping track of the running calls, doing the waiting, and sending each result when it's ready. If you need a list of open calls, maintain it in your own code.